**Do reads through the Claude Enterprise Plugins API show up on the Compliance API Activity Feed?**

Only one kind does. Downloading the archive of a member-owned plugin is recorded as `claude_plugin_archive_accessed`. The download endpoint is:

```
GET /v1/organizations/plugins/{plugin_id}/versions/{version}/content
```

Even for that download, a record is not guaranteed, so the absence of the event does not show that nobody fetched the files.

No other read is recorded. Listing plugins, looking one up, viewing version history, and reading installation settings or shares leave nothing on the feed. The event is also specific to member-owned plugins, so it does not cover archives of organization-owned ones.